Intermittent auth failures in a Zoom integration can come from reusing a refresh token that has gone stale. The fix is to save the new refresh token returned in every refresh response instead of keeping the old one. The partner-built Zoom plugin for Claude covers this in the Refresh Rotation Reminder of its OAuth runbook, which describes Zoom refresh tokens as rotating credentials.